**Q: For the approval dialog in my computer-use app, is printing the text the model wants to type good enough?**

Printing it raw is risky. With the Anthropic Python SDK's computer toolset (beta class `BetaAbstractComputerToolset20260801`), the model may be passing along content it read on the screen, and that content can hold characters a person cannot see. The approver has to read exactly what will run, so your `confirm` callback, the function asked before each call, should display both the tool name and its input with every invisible character escaped. `json.dumps` does the job, because it escapes every non-ASCII and control character:

```py
import json

prompt = f"Allow {context.member}?\n{json.dumps(context.input.to_dict(), indent=2)}"
```

Here `context` is the `BetaComputerConfirmContext` that the callback receives.